**When Claude Code can't use a host's web API at the start of a watch**

If the web API of your code host isn't usable at the moment Claude begins following a pull request, Claude misses its checks and comments. Claude Code calls this follow-up work a watch. The command that may reveal the cause is:

```
/ship terms
```

When it names one, correct the problem and re-enter `/steward`, including your previous arguments. Hosts of a kind other than those `/ship` works with, Gitea for example, leave the monitoring of checks and comments to you. The message that reports this situation contains the words `Claude can't see checks or comments on`.